**Comparison: The First Pilot and the Modernization Factory**

Anthropic's Code Modernization Playbook gives an example timeline of four phases: weeks 1-2, weeks 3-4, weeks 5-8 and month 3+. It describes the path from initial pilot to enterprise-wide transformation as typically predictable, with phases that build confidence and expertise while minimizing risk. The first and last phases differ as follows.

| | Weeks 1-2 | Month 3+ |
|---|---|---|
| Target | A low-risk, high-visibility legacy system | Increasingly complex systems |
| Examples | Batch reporting modules, standalone calculation engines, peripheral integration services | Core actuarial engines, real-time risk modeling platforms, integrated policy calculation systems |
| Characteristic work | Code archaeology | A modernization factory approach |

"Code archaeology" means analyzing program flows, mapping data dependencies and documenting the business rules embedded in legacy subroutines. The system chosen for it should be complex enough to showcase AI capabilities, yet isolated enough that issues won't impact core operations.

A "modernization factory" combines parallel teams working on different systems, shared libraries of conversion utilities, automated testing frameworks and continuous knowledge capture. By this stage, AI agents work with accumulated knowledge: they reuse proven conversion patterns, identify common anti-patterns before they cause issues and suggest architectural improvements beyond translation.

The playbook also explains why teams start small. It suggests that they might first refactor non-critical modules or migrate systems with fewer dependencies, learning and refining their practices before they reach core business systems. Success in those early projects builds organizational support and provides concrete examples of value that justify larger investments.